A newly hired security engineer has to brief his team on how Claude's desktop app is built. So far he has pieced together notes from colleagues, and he wants the vendor's own account of the sandbox and data flows.

Anthropic's Trust Center at trust.anthropic.com holds two relevant documents. The Claude Cowork Desktop Security Architecture Overview gives a detailed treatment of the threat model, sandbox boundaries, and data flows. He needs to request access to it on the Trust Center.

His company runs Claude Desktop on third-party (3P), the deployment mode that sends model inference through a provider the organization configures, so the second document applies as well. The Claude Desktop Security Overview (Third-party platforms) covers architecture, telemetry, and controls specific to Claude Desktop on 3P.